The optional `instructions` field of the `compaction` parameter supplies your own summarization prompt for Claude API on-demand compaction (beta `compact-2026-09-04`). It accepts up to 16,384 characters. A non-blank value takes the place of the API's prompt entirely, and omitting the field leaves the default in effect. In both cases the summarizer reads the whole conversation, earlier thinking included.

```json
{
  "compaction": {
    "type": "summarize",
    "instructions": "Summarize this trip plan. Retain each city and date agreed so far. Do not call tools; respond with the summary text only."
  }
}
```